An automation engineer launches Claude Code from a script with a strict setting for MCP servers, the external servers that Claude Code connects to. She also passes in her own agent definition, which lists the server that the agent needs. On an older build, the agent ran without that server.

Claude Code 2.1.153 changed this. The `--strict-mcp-config` flag no longer strips inline `mcpServers` from agent definitions that are passed explicitly. Two routes count as explicit: the `--agents` command-line flag and the `agents` option in the SDK. Servers written inline in definitions passed either way are left in place.

The same release made the remaining blocks easier to see. When a subagent's MCP server is blocked, Claude Code 2.1.153 surfaces a visible warning, so the engineer can tell that a server was blocked and look at her configuration.